Turning a containerized Claude Agent SDK agent (Python) into a Modal URL takes little code, because the agent itself stays unchanged. The sandbox receives two secrets (the `anthropic` secret and a generated token), a `modal.Volume` called `sessions_volume` at `/data`, and encrypted port 8000. Its first argument, `"serve"`, plays the role of `command:` in Docker Compose by being added to the image's ENTRYPOINT.

```python
app = modal.App.lookup("research-agent-hosting", create_if_missing=True)
image = modal.Image.from_dockerfile("hosting/Dockerfile", context_dir=".")
auth_token = secrets.token_urlsafe(32)
sandbox = modal.Sandbox.create(
    "serve",
    app=app,
    image=image,
    secrets=[
        modal.Secret.from_name("anthropic"),
        modal.Secret.from_dict({"AGENT_AUTH_TOKEN": auth_token}),
    ],
    volumes={"/data": sessions_volume},
    encrypted_ports=[8000],
)
print(sandbox.tunnels()[8000].url)
```

The Claude Cookbook recipe "Hosting your agent" keeps this pattern in `hosting/modal/modal_app.py`.